The terminal window in which Omar created his Claude agent for a used-book marketplace is long closed, and the ID it printed is gone. He needs that ID now to start a session.

Because he created the agent with `ant apply` (CLI 1.30.0 or later), the ID is saved in `claude-lock.json`, the lockfile written on the first run. Its `resources` object is keyed by file path:

```json
"resources": {
  "./agents/summarizer.md": {
    "kind": "agent",
    "id": "agent_011CYm1BLqPXpQRk5khsSXrs",
    "version": "1",
    "hash": "d23251c8d99b3613a64f3f8d87f5fad4",
    "stamp": "1"
  }
}
```

Omar looks up his agent file's path, here `"./agents/summarizer.md"`, and reads `id`. The entry also carries `kind`, `version`, `hash` and `stamp`. With the lockfile committed, his teammates can read the same ID from their own checkouts.